**For each change we kept in our Claude API latency work, I was going to note only the seconds it saves. A colleague says that's incomplete. Who's right?**

Your colleague. When many latency changes are weighed on an eval, a kept change's share has three parts: seconds, quality and cost per task. You read each one by switching off that change alone, leaving the rest of the chosen result intact, and seeing how the result moves.

Record all three, because seconds alone wouldn't show a quality or cost movement. Also expect the arithmetic to be loose: changes interact with one another, so adding every share together need not give the result's whole gain over your current setup.